**Summarize the old turns, leave the newest untouched**

During a debugging session with Claude, the latest exchanges may matter verbatim while the early ones can be condensed. The Messages API option that condenses older turns on request and retains the final few exactly as written, following the summary, is keep-tail compaction, a form of on-demand compaction. Whether thinking blocks in retained turns stay valid depends on the model having preserved thinking and on stated conditions being met.